**`content` as a list of blocks in a Claude vision request**

In the Claude API Python SDK (`anthropic`), the `content` field of a user message can be a list of content blocks, and that list is how an image reaches Claude. It holds an image block, `{"type": "image", "source": {...}}`, and a text block, `{"type": "text", "text": "..."}`, that carries the question. The message is passed to `client.messages.create`. Anthropic's examples put the image block first and the text block second, as in this call to Claude Opus 5.6:

```python
import anthropic

client = anthropic.Anthropic()

response = client.messages.create(
    model="claude-opus-5-6",
    max_tokens=16000,
    messages=[{
        "role": "user",
        "content": [
            {
                "type": "image",
                "source": {"type": "url", "url": "https://example.com/image.png"}
            },
            {"type": "text", "text": "Describe this image"}
        ]
    }]
)
```